### One variant looks slow, and I suspect retries

**Asker:** In my Claude API eval, variant B's latency is much higher, but I remember it hitting rate limits during the run. My harness retries quietly, so I can't tell. What should I have stored?

**Answer:** The attempt count, on every result row. With that number in the data, retries can be excluded from latency, so a variant isn't marked slower just for meeting more transient errors. The count also exposes the gap between attempts run and attempts scored. When retries leave no trace in the results, that gap appears only on the bill. Keep the retries themselves, with jittered backoff and a cap, and make each row say how many attempts it took.